The `supplier-quote-request` skill in Claude for Manufacturing states its guiding principle this way: "The quality of the package determines the quality of the bids." The package is the RFQ (request for quote) sent to suppliers. By the skill's account, a vague request brings defensive pricing, incomparable responses and a second round of questions that costs two weeks. Most of its work therefore goes into making the package complete and, where it cannot, listing everything missing and where each item should have come from.